**Claude apps gateway: an IP matches both my allow list and my deny list. Which wins?**

Deny wins. In `gateway.yaml`, the gateway checks `access_control.deny_cidrs` first and rejects a matching client even when `access_control.allow_cidrs` covers the same address.

Both lists hold CIDR ranges and start empty. They are matched against the client address after `trusted_proxies` resolution, the step where the gateway works out the real client behind a proxy listed in `listen.trusted_proxies`.

Adding any entry to `allow_cidrs` switches the gateway to default-deny, so an address that the list doesn't cover is refused. The health endpoints `/healthz` and `/readyz` are exempt from `allow_cidrs`.

```yaml
access_control:
  allow_cidrs:
    - 10.0.0.0/8
  deny_cidrs:
    - 10.20.0.0/16
```

Here a client in `10.20.0.0/16` is rejected although `10.0.0.0/8` contains it.